Sometimes a Developer API key for calling Claude should act as a service account instead of as an individual developer. Creating it is a task for an organization admin, since picking a service account is limited to admins. The admin clicks **Create key** in the Claude Console and chooses the service account under **Linked account**. A key made this way is known as a service account key.